**Telling whether a group with managed settings still exists**

*When I pull a group's Claude Code managed settings, can the response tell me if that group is still around?*

It can. The Claude API's Get RBAC Group Claude Code Managed Settings endpoint returns a `BetaClaudeCodeRBACGroupManagedSettings` object, and its `rbac_group_status` field (a `BetaClaudeCodeRBACGroupStatus`) reports whether the group remains one of the organization's RBAC Groups. Read the nested `type`:

- `active`: the group is still one of the organization's RBAC Groups.
- `deleted`: it is not.
- `unknown`: the check cannot be made right now.

```json
"rbac_group_status": {
  "type": "active"
}
```

Handle `unknown` separately from `deleted`, since it says nothing either way about the group. The endpoint is part of the Claude Code Managed Settings API, a beta available only to Claude Enterprise organizations.